Because Claude Code runs as a local client, the OAuth callback from Asana has to arrive on the user's own computer, where Claude Code catches it. That is why the Asana OAuth app for the V2 MCP server connection is registered with a `localhost` redirect, and why the address is not a mistake. The Asana plugin's `/asana-setup` command confirms the point and gives the value to register:

```
http://localhost:8080/callback
```